**Q: Does shrinking a photo before sending it to the Claude API really save much? I figured an image was an image.**

It saves a lot, because the Claude API tokenizes images by pixel area, at roughly one token per 28×28 patch. Cost follows resolution, not how much useful information the picture holds. The Claude Cookbook guide "Cost Optimization on the Claude API" (published August 9, 2026) measured this on an insurance claim photo with the token counting endpoint. At its native 2048x1536, the request came to 4,088 input tokens. Downscaled to 960x720, the same request came to 928 tokens. Pick the minimum resolution that your task needs; 1280×720 is the guide's safe default and caps an image at about 1,200 tokens.